**A reusable Python helper that disconnects one customer**

To disconnect a Linked billing customer and learn which connections ended, a Python function needs three steps: post the revocation with a 10-second timeout, raise an error unless the call succeeded, and return the `revoked_connection_ids` list. The client assertion is your app's JWT, kept in the file named by `CLIENT_ASSERTION_FILE`. The HTTP library is `httpx2`, which ships with the Anthropic SDK. Claude Platform OAuth is in beta.

```python
import os
from pathlib import Path

import httpx2


def unlink(connection_id):
    jwt = Path(os.environ["CLIENT_ASSERTION_FILE"]).read_text().strip()
    response = httpx2.post(
        "https://auth.claude.com/v1/oauth/revoke",
        json={
            "connection_id": connection_id,
            "client_id": "clid_01ABcDeFgHiJkLmNoPqRsTuV",
            "client_assertion_type": "urn:ietf:params:oauth:client-assertion-type:jwt-bearer",
            "client_assertion": jwt,
        },
        timeout=10,
    )
    if not response.is_success:
        raise RuntimeError(f"Revoke failed: {response.status_code} {response.text}")
    return response.json()["revoked_connection_ids"]
```